Two engineers at a bike-share company divide the work on a Claude agent that checks dock availability through the company's own tool server. One writes the agent definition, the other writes the code that starts each run, and neither is sure who handles the server's login.

Claude Managed Agents, reached in the Python SDK through `client.beta`, divides an MCP server connection along that same line. The agent declares the server in `mcp_servers` by name and URL and carries no authentication details. Credentials are kept in a vault, and the session attaches it through `vault_ids`, so the login falls to the second engineer.

```python
agent = client.beta.agents.create(
    name="Dock Agent",
    model="claude-opus-5-6",
    mcp_servers=[
        {"type": "url", "name": "my-tools", "url": "https://my-mcp-server.example.com/sse"},
    ],
    tools=[{"type": "mcp_toolset", "mcp_server_name": "my-tools"}],
)

session = client.beta.sessions.create(
    agent=agent.id,
    environment_id=environment.id,
    async_tools={"type": "enabled"},
    vault_ids=[vault.id],
)
```

Here `environment` and `vault` are objects that were created beforehand.